Connectors are a feature of Claude, the AI product from Anthropic. A connector links Claude to the tools and data sources that a team already uses, so the team's existing software and information become things Claude is connected to. The feature covers both sides of that description: tools that a team works in, and data sources that hold the team's information. The Claude Help Center keeps a collection named Connectors for this feature and sums up its purpose in one line: "Connect Claude to the tools and data sources your team already uses."